Slower response times, lower quality, or hiring "to scale their team in an unsustainable fashion" are the three options businesses face in customer support, according to one executive quoted in Anthropic's case study on Intercom. He also pointed to the time reps lose looking up authoritative answers to questions already familiar to them, and called support very expensive to deliver. The speaker was Fergal Reid, VP of AI at Intercom, the company behind the Claude-powered agent Fin.